A museum's PHP audio-guide backend asks Claude the same exhibit questions over and over. The developer would like stored answers returned without a network call, and currently wraps each call site in its own cache check.

Middleware in the Anthropic PHP SDK, meaning code run around every HTTP request, can do this in one place. The key is `$next`, the closure that runs the remaining middleware and sends the request. How often you call it decides what happens:

- One call forwards the request.
- No call lets the middleware return a response of its own, such as a cached one.
- Several calls send follow-up requests, as a custom retry would.

```php
$cached = function ($request, \Closure $next) use ($lookup) {
    return $lookup($request) ?? $next($request);
};

$client = new Client(requestOptions: ['middleware' => [$cached]]);
```

`$lookup` is the museum's own function, returning a `ResponseInterface` or `null`.